To get `expires_at` on every file object and uploads that detect the type when `Content-Type` is left off, a Claude Files API integration makes one change that also affects its paging code. Afterward, lists return `{ data, next_page }` and are navigated with `page`, a set of at most 100 `ids[]`, or the SDK's auto-pagination helpers. The old cursors `before_id` and `after_id` start producing a 400 error, unless the request sends `anthropic-beta: managed-agents-2026-04-01`. The change behind all of this is removing the `files-api-2025-04-14` beta header.